**`vcs_state_changed` events: three refinements**

`vcs_state_changed` events in the Claude Agent SDK for TypeScript changed across three releases:

- Version 0.3.232 populated the `branch` field for push operations, taking the value from the pushed ref.
- Version 0.3.234 made the events report the directory in which the shell finished, so an inner `cd` is reflected.
- Version 0.3.238 changed push events to emit one event per pushed branch.

A consumer on 0.3.238 or later has all three behaviors.